**Half our Claude calls go via Vertex AI. For a cost audit, do I trust the org analytics or look elsewhere?**

For the Vertex AI half, don't presume coverage. The documentation page for the Usage and Cost Analytics API doesn't list Vertex AI, Amazon Bedrock or Microsoft Foundry traffic, so its reports may not contain those calls. Find out whether that traffic appears in the usage reports of an organization you hold a credential for. If it does, those reports can be your data. Otherwise you have two other places to profile from: the `usage` objects your application has logged, or the billing view of the cloud platform itself. The same reasoning holds for Bedrock and Foundry.